**Q: I always assumed hyphens in Claude Code slash commands had to be typed for the menu to find them. Do I really need the dash in `/add-dir`?**

Not for menu highlighting, provided you run Claude Code v2.1.236 or later. Type this:

```
/adddir
```

Claude Code highlights `/add-dir` in the `/` command menu, and pressing `Enter` runs that highlighted suggestion. It works because the matcher disregards the separators `-`, `_`, and `:` when it compares your letters with a command's name or alias.

The leniency covers separators, and it doesn't extend to misspellings. If you get a letter wrong, nothing is highlighted, and `Enter` submits the text as you typed it and reports "Unknown command".